**Q: I'm a postdoc in a university math department. Can I apply for the Claude Team plan for scientists, or is it only for wet labs?**

Your field qualifies, but the application should come from your principal investigator (PI). The Claude Team plan for scientists is open to PIs or equivalent at accredited universities and nonprofit research institutes working in the natural sciences, mathematics, computer science, engineering, and related fields. Eligibility as PI is verified at sign-up. After that verification, the PI can add other group members, including postdocs, graduate students, and researchers. The usual route for you is to have your PI apply and then invite you to the group.